Femi has lost the secret for an API key that his nonprofit's intake tool uses. He still has the key's ID written down and hopes a lookup by ID will hand the secret back.

It won't. The Claude API's beta Organization API includes Retrieve API Key, an Admin API endpoint:

```
GET /v1/organizations/api_keys/{api_key_id}
```

It retrieves information about a single API key in the organization, looked up by its ID, and it never returns the key's secret value. The endpoint is intended for programmatic key management, and calling it requires an Admin API key.

The lookup can tell Femi about the key, provided he has an Admin API key to call it with. To view or create his own API keys, he goes to the API keys page in the Claude Console, where he can create a new one for the tool.